Resolving a codegen sync conflict in the Anthropic Ruby SDK's list of requires ends with a load test, `bundle exec ruby -e 'require "./lib/anthropic"'`. Before that, according to the anthropic-sdk-ruby CLAUDE.md, the two sides are handled differently. Lines the generator added are accepted, lines the generator removed stay removed, and no hand-written `require_relative` is dropped. The file this procedure applies to is `lib/anthropic.rb`.